**Code review: a prompt template for a code-graded Claude eval**

A teammate submitted this Python function for an eval that tests whether Claude can count an animal's legs. The plan is to score each output by comparing it with a golden answer, the expected result, such as `"2"`.

```python
def build_input_prompt(animal_statement):
    user_content = f"""<animal_statement>{animal_statement}</animal_statement>
How many legs does the animal have?"""
    return [{"role": "user", "content": user_content}]
```

**What works.** The structure matches the Claude Cookbook recipe "Building evals" (March 3, 2024). Evals often store a set of variable inputs that are fed into a prompt template at test time, and this function is that template. It inserts the variable into an f-string between `<animal_statement>` XML tags and returns `[{"role": "user", "content": user_content}]` as the messages list.

**What to change.** The prompt never specifies the answer format. Code-based grading uses standard code, mostly string matching and regular expressions, and this eval intends an exact match:

```python
def grade_completion(output, golden_answer):
    return output == golden_answer
```

Any reply phrased as a sentence would fail that comparison even when the count is right. The recipe designs its task around the grader by ending the prompt with a format instruction, and the same line should be added here:

```python
def build_input_prompt(animal_statement):
    user_content = f"""<animal_statement>{animal_statement}</animal_statement>
How many legs does the animal have? Return just the number of legs as an integer and nothing else."""
    return [{"role": "user", "content": user_content}]
```

**For other tasks.** Exact match is one common form of code-based grading. Another is checking that the output string contains one or more key phrases.